While wiring a library catalog to an AI assistant, Tomasz wonders where his API client should live. If he puts it next to the tool registrations, how many times will it be created?

In v2 of the MCP TypeScript SDK, the server is built by a factory function such as `createServer(): McpServer`, which constructs the server and registers its tools. The function that serves it decides how often the factory runs: `serveStdio` calls it once per connection, and `createMcpHandler` calls it once per HTTP request.

Anything placed inside the factory is therefore built again for each connection or request. The example server in Anthropic's mcp-builder skill (anthropics/skills repository) keeps its upstream API client, the `apiRequest` function, at module scope, outside the factory, so every server instance shares it.

```typescript
serveStdio(createServer);                       // factory called per connection
const handler = createMcpHandler(createServer); // factory called per HTTP request
```